Someone using the Claude Science plugin in chat or Cowork may see those tokens counted under `chat`, `cowork` or `chat_cowork_unified` (Chat and Cowork unified) in a per-product usage report. The Claude API's Get Token Usage By Dimension endpoint, in beta at `GET /v1/organizations/analytics/usage`, can report plugin use under those surfaces. Claude Science itself has its own value in the `product` dimension, which is `science`.